**A service nobody remembers setting up**

While tidying his organization's setup, Felix finds a service that has no creation entry in his log. A teammate recalls only making a key for it.

The Compliance API activity `service_key_created`, returned by `GET /v1/compliance/activities`, is logged when a new org service key is created. Its fields are:

- `key_name`: the key's human-readable name.
- `service_name`: the service the key belongs to.
- `is_service_created`: a boolean saying whether the org service was implicitly created in the same request.
- `scopes` (optional): the scopes granted to the key.
- `service_key_id` (optional, may be `null`): the ID of the created key.

Felix filters with `activity_types[]=service_key_created` and looks for his service in `service_name`. If `is_service_created` is `true`, the service came into being along with the key, and `service_created` is logged only for explicit creation.